**Questions and answers on the 3-statement-model skill's audit checks**

*What is being audited?*
A completed template that links an income statement, balance sheet and cash flow statement, filled in under the 3-statement-model skill from the model-builder plugin in Anthropic's financial-services repository.

*How are the checks grouped?*
They start with currency consistency and continue through balance sheet integrity, cash flow integrity, retained earnings, working capital and the debt schedule. Equity financing is labeled 6b and the net operating loss (NOL) schedule 6c. Scenario hierarchy, formula integrity and credit metric thresholds come last.

*Which cash figures must agree?*
Ending cash on the cash flow statement has to equal cash on the balance sheet, and monthly closing cash has to equal annual closing cash.

*What does each other cash flow line tie to?*
Net income and stock-based compensation (SBC) both tie to the income statement. Depreciation and amortization ties to its schedule, capital expenditure ties to the DA schedule, and movements in accounts receivable, inventory and accounts payable tie to the working capital schedule.

*Which cost lines may not be hardcoded?*
The formula integrity check names five: cost of goods sold (COGS), sales and marketing (S&M), general and administrative (G&A), research and development (R&D) and SBC. Each must be driven by a percentage of revenue. SBC is therefore tested under both cash flow integrity and formula integrity.

*What else does formula integrity require?*
Projection years must use consistent formulas, and the model must be free of #REF!, #DIV/0! and #VALUE! errors.